**Q: My app generates its own frames and audio. I believe the Zoom Video SDK for Windows lets me hand over custom media objects at join time. Does it?**

It does. `ZoomVideoSDKSessionContext`, the structure given to `joinSession`, has four pointer fields for custom media. As the Windows API reference in the partner-built Zoom plugin (Anthropic's knowledge-work-plugins repository) describes the types, `externalVideoSource` takes a video source for injection, `virtualAudioMic` takes a virtual audio microphone for injection, `virtualAudioSpeaker` takes a virtual audio speaker, and `preProcessor` takes a video preprocessing object. Their declarations are:

```cpp
IZoomVideoSDKVideoSource* externalVideoSource;
IZoomVideoSDKVirtualAudioMic* virtualAudioMic;
IZoomVideoSDKVirtualAudioSpeaker* virtualAudioSpeaker;
IZoomVideoSDKVideoSourcePreProcessor* preProcessor;
```